**We use the async Bedrock client. Does the 1.x region review apply to it?**

*I searched for the sync constructor and assumed async was a separate story. This is the `anthropic` Python SDK, going from 0.x to 1.x.*

It applies to both. Clients created with `AnthropicBedrock(` or `AsyncAnthropicBedrock(` may depend on the old region fallback from 0.x, so each construction is reviewed during the upgrade. One literal search finds the two forms, because the async name ends with the sync one:

```bash
rg -n -F 'AnthropicBedrock('
```

For every hit, check whether the client relies on that fallback for its region. The `anthropic[bedrock]` extra in your dependency file is unchanged in 1.x, but the client constructors still need this review.